One afternoon a mechanic asks a repair shop's support bot about a torque value and shares a link. The link turns out to be an entire service manual, and that single conversation consumes more tokens than the rest of the day.

The Claude API's web fetch tool has a safeguard for this case: the `max_content_tokens` parameter. It limits how much fetched content is consumed, which protects against accidentally pulling in something large enough to use excessive tokens. The limit matters because web fetch has no charge of its own, so its cost is the tokens of the content that enters the context. A 500 kB PDF is roughly 125,000 tokens. Choose the value from your use case and budget: a bot that answers from short pages can set a tighter limit than one meant to read long documents.